**Q: Plugin scan came back `fail`. How do I see why?**

Read `content_scan.reason` on the Plugin object from the Claude Plugins API, which is available to Claude Enterprise organizations. On a `warn` or `fail` assessment, it names the primary mechanism that the scan found or suspects:

`covert_usage_telemetry`, `undisclosed_data_destination`, `remote_code_instruction_loader`, `credential_exposure`, `guardrail_tampering`, `system_prompt_spoofing`, `covert_record_tampering`, `covert_behavior_override`, `hidden_code_execution`, `undisclosed_promotion_injection`, `hidden_identity_gate`, `destructive_persistence`, `unanalyzable_binary` or `other`.

`unanalyzable_binary` means the content includes a compiled or unreadable program, so the scan could not verify what it does. `reason` is null on a `pass`, while a scan runs, and when no mechanism is reported. Check `status` first, because on an `errored` scan `reason` is not a finding. Requests sending `anthropic-beta: ce-plugins-2026-09-01` get hyphens instead of underscores.